# Design note: governance hooks for an agent runtime that consumes MCP events

**Context.** An enterprise agent runtime acts as a Model Context Protocol client and adopts the Events extension (SEP-3415, created 2026-10-05), so agents can react to upstream occurrences. The extension mandates no specific governance mechanism. It is designed to make governance possible, which leaves the runtime to build it.

**Audit.** All subscription state belongs to the client. The runtime can therefore inspect the client SDK's subscription registry to see what is being watched, and it can log every action that an event triggered.

**Intake.** An event's payload comes from an external system. Before any of it reaches an LLM, the client SHOULD sanitize or sandbox it. The model to follow is the one the MCP specification already sets out for tool results.

**Policy.** Clients SHOULD support a policy evaluation step placed after an event is received and before an action executes. How policies are written is the application's business. The protocol defines no policy language, so the runtime picks its own.

**Authorization.** An arriving event grants no privilege. Under SEP-3415, receipt is not authorization to act, and a tool call made in response goes through normal MCP authorization like any other call.

**Rate.** For poll delivery, where the client calls `events/poll` repeatedly, the server supplies `nextPollMs` to adjust polling frequency dynamically. The runtime SHOULD honor it, and enterprise deployments are free to impose further rate limits.

**Resulting order.** Receive the event, sanitize or sandbox the payload, evaluate policy before acting, execute under normal authorization, and log the action.